`toolResults...` in a manual Claude Go SDK loop spreads the collected `tool_result` blocks into one call to `anthropic.NewUserMessage`. The function is variadic, so it can take the whole slice this way. The outcome is one user message containing every result for the assistant reply that was just processed.

```go
toolResults := []anthropic.ContentBlockParamUnion{}
// append one anthropic.NewToolResultBlock(...) per tool call
messages = append(messages, anthropic.NewUserMessage(toolResults...))
```

If the slice is empty, the loop breaks beforehand instead of sending an empty message.